An identity administrator whose company signs employees in through Okta is asked to help configure the gateway and wants a starting file instead of a blank page. The anthropics/claude-code repository provides one in its Claude apps gateway on AWS example, under `examples/gateway/aws`. The file is `gateway.yaml.example`, a gateway config template described as AWS-shaped. It uses Amazon Bedrock as the upstream and Okta as the IdP, or identity provider. Since both match her company's setup, it is a natural template for `gateway.yaml`, the config that the example's `Dockerfile` bakes into the runtime image. The template belongs to a working example rather than a supported production deployment, so she is expected to adapt it to her own environment.